**If quality held and spend dropped, why does anyone care how a change to my Claude app saved money?**

An eval-driven cost-reduction search has a third adoption gate besides quality band and cost margin, called mechanism. It requires the mechanism you predicted to appear in the measurements. Suppose you propose a prompt edit with the claim "this edit removes duplicate lookups." That claim must show up as fewer tool calls, not just as a lower bill. If spend fell while tool calls stayed flat, the saving came from something other than your explanation. A cost win with the wrong mechanism is an unexplained confound that will not survive contact with production, so the change is rejected. State the predicted mechanism before the run, then check the matching measurement afterward.